Zero data retention (ZDR) with Enterprise Frontier Safeguards (EFS) is an offering that companies building products on Claude can extend to their eligible customers. Anthropic, announcing the beta on December 17, 2026, said those customers can get access to its most capable models inside the company's products. That access comes with ZDR and with automated safety monitoring, whose stated role is to help detect sophisticated misuse.